**Briefing for a new operator of self-hosted Managed Agents**

Before taking over a self-hosted Claude Managed Agents environment, learn where it runs, which calls are yours and what data remains afterward.

*Status and platforms.* Reading queue depth and stopping sessions and workers are beta features, and the beta header is `managed-agents-2026-04-01`. Three platforms have them: the Claude API, Claude Platform on AWS, and Claude Models on Google Cloud (Anthropic managed). Google Cloud differs in one respect, as the worker there is one that you write, and it calls the Environments Work endpoints.

*Division of labor.* Workers claim items from the environment's queue and keep them alive. The worker helpers take care of that claim and keep-alive loop, so where you use them, those endpoints aren't ones you call directly. Your monitoring or operations tooling makes the other two kinds of call, queue statistics and stop.

*Your main control.* To have the worker shut down one particular session, send `POST /v1/environments/{environment_id}/work/{work_id}/stop`. From a terminal, that's `ant beta:environments:work stop`. In code, the name depends on the SDK: Go and C# use `client.Beta.Environments.Work.Stop()`, PHP uses `$client->beta->environments->work->stop()`, Java and Rust use `client.beta().environments().work().stop()`, and Python, TypeScript and Ruby use `client.beta.environments.work.stop()`.

*Data retention.* Managed Agents isn't eligible for zero data retention (ZDR). The one exception is self-hosted Managed Agents under Legacy ZDR. A session is a stateful resource, and its transcript stays until you delete it.